Hurrying through a policy edit, a school district's sysadmin puts quotation marks around a `true`, and in a different plugin's entry he leaves a `null`. He wonders which typo matters for Claude Code.

The options `allowManagedModsOnly` and `forceHotReloadPrompt` of the built-in `sec-default` plugin are on unless absent or `false`. A mistyped `"true"` or `1` still turns them on, so the quoted value alone would still lock.

The `null` is the harmful one. A value the settings schema rejects, `null` or an object, in this or any other `pluginConfigs` entry makes the Claude Code CLI ignore the whole `pluginConfigs` key with a settings warning. The option then reads as unset. From a host that starts Claude Code with `--managed-settings`, `allowManagedModsOnly` is still read where the rejected value is another one. He removes the `null` and writes a plain boolean:

```json
"options": { "allowManagedModsOnly": true }
```